**Which account a user needs for Claude Code on Claude for Government**

Users of the Claude Code command-line tool (early access in Claude for Government) sign in with the account they have on the Claude for Government portal. Those accounts must exist before the tool is connected. An administrator preparing a rollout should confirm two things per person: that the person is covered by a routing rule, and that one or more models are enabled on the person's seat tier.